`Cross-matter context` is a setting in the practice-level CLAUDE.md of the claude-for-legal corporate-legal plugin. The plugin's `matter-workspace` skill, which manages a separate workspace for each client or engagement, states that it never reads across matters unless this setting is `on`. The skill's aim is that context from one matter does not leak into another.